Logs from Mateo's authorization server show it downloading the same app description on every single login to his sports-statistics Model Context Protocol (MCP) server. He considers storing each file forever to stop the repeated requests.

The files are Client ID Metadata Documents, JSON metadata hosted at the HTTPS URL that a client uses as its `client_id`. MCP authorization (version 2026-07-28) recommends three behaviors for authorization servers that support them. The server SHOULD fetch the metadata document when it encounters a URL-formatted `client_id`. It SHOULD cache metadata while respecting HTTP cache headers. It SHOULD follow the security considerations in Section 6 of draft-ietf-oauth-client-id-metadata-document-00 and in MCP's Client ID Metadata Document Security guidance.

Mateo adds a cache whose lifetime follows the HTTP cache headers returned with each document, rather than keeping files indefinitely, and reviews both sets of security considerations.